Hana builds a research assistant in PHP for a market analysis firm. Long conversations pile up old reasoning, she downloads web pages with her own scraper, and her tools can't hand documents back to Claude. Her copy of the Anthropic PHP SDK (anthropic-sdk-php) is version 0.3.0.

Version 0.4.0, released on 2025-11-24, added matching features: context management, including the ability to clear thinking, autocompaction, the `web_fetch_20250910` tool, and documents in tool results. It also added support for Claude Opus 4.5, Claude Sonnet 4.5, Effort, advanced tool use features, Computer Use v5 and Agent Skills. Hana should budget time for the upgrade, because 0.4.0 also had breaking changes: redesigned client methods, `toProperties()` in place of `toArray()`, and exposed services and service contracts.